A freelance consultant paying for his own learning wants to know which model a course runs on, and where that model stood among its siblings, before he starts the exercises.

The Bedrock Edition of Anthropic's Prompt Engineering Interactive Tutorial uses Claude 3 Haiku. The tutorial's README described Claude 3 Haiku as Anthropic's "smallest, fastest, and cheapest model." It also said that Anthropic had two other models, Claude 3 Sonnet and Claude 3 Opus, and that both were more intelligent than Claude 3 Haiku, with Claude 3 Opus the most intelligent.

That ranking is Anthropic's description of its lineup as written in the README, which linked to a models overview at `https://docs.anthropic.com/claude/docs/models-overview`. For the consultant, the practical point is that the tutorial is built around Claude 3 Haiku, not Claude 3 Sonnet or Claude 3 Opus.